**`/access` in Claude Code**

`/access` is a built-in Claude Code command, typed at the start of a message inside a session. It opens a list of the verification programs that your account is in, with the Cyber Verification Program as one example. The list is read-only. Two conditions apply: you need a Claude subscription, and your Claude Code version must be v2.1.334 or later.

```
/access
```